**Q: Does Anthropic have an AI model guess which tests to run on a pull request?**

No, the selection is deterministic. As Sachin Malhotra described it in September 2026, Anthropic built a deterministic test impact analysis service, also called a test selection service, that determines which tests run on each change based on past performance and package relevance. It depends on two deterministic components staying in sync. The "listener" records the test results from every continuous integration (CI) run. The "selector" reads that test result history and determines which tests run on which opened pull requests. Malhotra noted that the practice isn't uncommon and that a category of vendors has offerings in this area.